The Claude Desktop app and claude.ai in a browser both fetch their application code and user content from Anthropic CDN (content delivery network) hosts. That makes their network needs broader than those of the standalone Claude Code CLI. An allowlist written only for the CLI does not account for these CDN hosts, so an administrator supporting the Desktop app or the browser app has to add them separately. Two examples are `assets-proxy.anthropic.com` and the `*.claudeusercontent.com` origins that serve artifacts.